**Decision Guide: Helper, Pipe or Virtual Device in the Zoom Video SDK for Linux**

The Video SDK for Linux architecture guide in the partner-built Zoom plugin (repository anthropics/knowledge-work-plugins) sorts media work by whose stream it is and where the data comes from. The questions below lead to the right component.

**Are you controlling your own stream?** Use a Helper, the SDK object that controls your streams. Calling `videoHelper->startVideo()` turns on your camera.

**Are you receiving someone else's stream?** Use a Pipe. Calling `user->GetVideoPipe()->subscribe()` delivers that user's video.

**Are you supplying custom media, or running headless?** Use a virtual device, and set it before joining the session.

| Need | Interface |
|---|---|
| Send custom audio | `IZoomVideoSDKVirtualAudioMic` |
| Receive audio (headless) | `IZoomVideoSDKVirtualAudioSpeaker` |
| Send custom video | `IZoomVideoSDKVideoSource` |
| Send custom share | `IZoomVideoSDKShareSource` |

**Does the application use raw audio features?** Linux then requires PulseAudio. Run `sudo apt install -y pulseaudio`, and create `~/.config/zoomus.conf` with a `[General]` line followed by `system.audio.type=default`.

**Will received frames be drawn in a GTK interface?** Rely on the GLib main loop for thread safety. The pipe's delegate passes each frame to `g_idle_add`, which marshals it to the main thread. The callback updates the UI there and returns `G_SOURCE_REMOVE`.

```cpp
class GtkVideoRenderer : public IZoomVideoSDKRawDataPipeDelegate {
    void onRawDataFrameReceived(YUVRawDataI420* data) override {
        g_idle_add([](gpointer user_data) {
            YUVRawDataI420* data = (YUVRawDataI420*)user_data;
            // Update GTK UI safely
            return G_SOURCE_REMOVE;
        }, data);
    }
};
```